**Test sets with voice clips or attachments on the OpenAI SDK compatibility layer**

Running an existing OpenAI SDK test set against Claude will produce 400 errors for any case that includes a voice clip or an attached file as a content part. Neither audio nor file input is supported by the OpenAI SDK compatibility layer of the Claude API. The cases to look for are messages containing a `file` part or an `input_audio` part.